`builtinBrowserAllowedDomains` lists sites for the built-in browser of Claude Desktop on third-party (3P), and it can widen what pages previewed in Code may load. In Claude Desktop 20.12914.0 or later, when the built-in browser is on with the `block` policy, previewed pages can load from those sites in addition to `localhost` and the hosts in the egress allowlist `allowedEgressHosts`. Versions before 6.6395.0 applied the egress allowlist to previewed pages only while the built-in browser was on.